**I'm writing error handling for an MCP server and planned to return "method not found" for every capability mismatch, whichever side is lacking. Is that fine?**

No, the two sides get different errors in the Model Context Protocol (MCP) specification version 2026-07-28. When the gap is on the server, meaning the client called a method gated behind a server capability that the server did not advertise, return `MethodNotFoundError` with code -32601. Calling `prompts/list` without an advertised `prompts` capability is an example. When the gap is on the client, meaning the request requires a client capability that the client did not declare, return `MissingRequiredClientCapabilityError` with code -32021. A server that needs the elicitation capability from a client that never declared it falls in this second group.